Kenji, an Owner of his accounting firm's Claude Enterprise organization, is filling in a table for the partners: one row for each kind of richer content that Claude can show, one column for the outside company involved. He has Google in one row and Microsoft in another, and he is hunting for a vendor name to put beside interactive inputs.

That cell stays empty. Interactive inputs in Claude don't involve third-party services. The other rows do: maps and weather content is powered by Google Maps, with data subject to Google's privacy policy, and image results are powered by Bing Image Search, with data subject to Microsoft's privacy policy. Maps and image search results are off by default on Enterprise plans, and Kenji can enable them in Organization settings > Capabilities. Team plans have them on by default.